**Integration test without fixture files**

*I want a test that exercises the file upload in the Anthropic Java SDK, and I'd rather not commit sample files to the repo. Can the content live in the test itself?*

Yes. The SDK accepts in-memory bytes when you wrap them in a `java.io.ByteArrayInputStream`. Pass that stream to `value(...)` on the builder of `MultipartField`, the class that the SDK uses for file content. Name the file with `.filename("document.txt")` and label it with `.contentType("text/plain")`.

```java
FileUploadParams params = FileUploadParams.builder()
    .file(
        MultipartField.<InputStream>builder()
            .value(new ByteArrayInputStream("content".getBytes()))
            .filename("document.txt")
            .contentType("text/plain")
            .build()
    )
    .build();

FileMetadata fileMetadata = client.files().upload(params);
```

With `client` as an `AnthropicClient`, this uploads the bytes of the string `"content"` and returns a `FileMetadata`.